How does the reviewing model learn what a Claude Haiku 4.5 coding agent has done so far? The agent passes nothing by hand. Calling `advisor()`, which accepts no parameters, forwards the task together with every tool call and result automatically, so a stronger reviewer has the full conversation transcript in view. That description is how the Haiku coding block, Anthropic's alternative system prompt for the advisor tool (beta on the Claude API), introduces the advisor to the executor.